A database administrator types quick commands into Claude Code with the `!` prefix and wants them to run as PowerShell. She also maintains a skill, a reusable prompt-based workflow, that contains `` !`command` `` blocks written in PowerShell syntax.

Each need has its own setting. For the interactive `!` commands, she sets the default shell in `settings.json`:

```json
{
  "defaultShell": "powershell"
}
```

For the skill, she adds one line to its frontmatter, which makes its `` !`command` `` blocks run in PowerShell:

```yaml
shell: powershell
```

Both settings depend on Claude Code's PowerShell tool being enabled. Where it isn't on by default, such as on Linux, macOS, or WSL, she enables it with `CLAUDE_CODE_USE_POWERSHELL_TOOL=1`, and those platforms also need PowerShell 7 or later.